**Q: I'm wiring up a raw HTTP client and want to match Anthropic's examples. Which beta flag and version string do they use when archiving a memory store?**

The beta flag is `agent-memory-2026-07-22` and the version is `2026-10-21`. As headers:

```
anthropic-version: 2026-10-21
anthropic-beta: agent-memory-2026-07-22
```

That pair appears in all three example requests for the Claude API's memory store archive call: the one sent to `api.anthropic.com`, the one for Claude Platform on AWS, and the one for Google Cloud (Anthropic managed). The host and the authentication method differ among those platforms, while these two header values stay the same. Test against a store you can afford to lose, as archiving a memory store is permanent.